Two separate chats running through the same PHP client need two separate state objects once SDK-side refusal retries are active for Claude beta messages calls. The rule in the Anthropic PHP SDK is one per conversation, handed over as `requestOptions: ['fallbackState' => $state]`. The retries come from `RefusalFallbackMiddleware`, intended for providers without server-side fallbacks. Its namespace, `Anthropic\Lib\Middleware`, also contains the state class, `BetaFallbackState`.

```php
use Anthropic\Lib\Middleware\BetaFallbackState;

$stateA = new BetaFallbackState(); // conversation A
$stateB = new BetaFallbackState(); // conversation B

// Conversation A passes requestOptions: ['fallbackState' => $stateA]
// Conversation B passes requestOptions: ['fallbackState' => $stateB]
```